# Forum Answer: "My Bedrock script broke after installing anthropic 1.0"

**Question.** My Python script uses `AnthropicBedrock` and has never set an AWS region. It began raising an error after I upgraded the Anthropic Python SDK. Is anything else about to break?

**Answer.** The error is intended. In v1.0, released August 20, 2026, `AnthropicBedrock` stopped falling back to `us-east-1` and raised an error whenever no AWS region was configured. Configure the region explicitly, using `us-east-1` if you want the old destination.

Several other changes shipped in the same version.

*Async raw responses.* If you use `.with_raw_response` on the async client, parsing the result became an awaitable step:

```python
parsed = await response.parse()
```

*The HTTP library.* The SDK's HTTP layer moved to `httpx2`, a maintained fork of `httpx` with a compatible API. Any `Timeout`, transport, or custom `http_client` that you construct yourself had to come from `httpx2`. Code that sticks to the `DefaultHttpxClient` helpers saw no change. Mocking or tracing libraries that work by patching `httpx` needed one call at startup, `httpx2.alias_httpx()`.

*Removed surface.* Search your code for `temperature`, `top_p`, and `top_k` in calls to Messages methods, because v1.0 dropped all three parameters there. The legacy Text Completions API went away, as did the client-side `compaction_control` option of the tool runner. These were long-deprecated before removal.

*Interpreter.* Python 3.10 became the minimum version.

That list of removals covers the highlights. The v1 migration guide in the `anthropic-sdk-python` GitHub repository recorded every change with a before-and-after snippet, and it is worth reading end to end before you redeploy.